`CLAUDE_CODE_SESSION_ID` is an environment variable that Claude Code places in the subprocess environment of its Bash tool. It was added in version 2.1.132 of Anthropic's agentic coding tool. The value it holds matches the `session_id` that is passed to hooks, so a Bash tool command and a hook see the same identifier for the session.

```
CLAUDE_CODE_SESSION_ID
```